A brand manager at a hotel group, Anneke, built her company's fonts and colors into a design system at claude.ai/design. Now the events team wants slide decks from Claude in that look, and she's unsure whether every colleague has to move something over.

A design system that lives in standalone Claude Design (claude.ai/design) has to be migrated first, before Claude Slides, the feature that builds decks in conversations with Claude, can use it. The work doesn't fall on each employee: one person can migrate every design system in the organization from the **Artifacts** page.

Anneke can do the migration herself. With the design system set up in Claude, the events team can have decks built in the brand's fonts and colors, and can choose it under **+ > Design system** in the message box before sending a request.